**We scanned last week and have merged commits since. I assume the old Claude Security report is useless for patches now?**

New commits don't rule it out. The Claude Security plugin for Claude Code can still produce patches from an earlier scan's report, on one condition: the commit that was scanned must be in your current history. The report directory's `CLAUDE-SECURITY-REVISION-<commit>.json` file, the revision stamp, records which commit that was. When the scanned commit is part of your history, start the fix flow as usual with **Suggest patches** in the `/claude-security` menu. When it isn't, the old report can't be used for patches, and you should take the fresh scan that the plugin offers.